`/v1/user_profiles`, the set of endpoints that registers end customers so Claude requests can be attributed to them, is absent from Amazon Bedrock, Vertex AI and Microsoft Foundry. Code running against those platforms can't call it there. Profiles for that traffic are created in a Claude API organization instead, and for Bedrock and Vertex AI an organization on Claude Platform on AWS also works. Before any profile ID is sent, the AWS account, Google Cloud project or organization holding the Foundry resource has to be linked to the organization with the profiles. Foundry covers only deployments hosted on Anthropic.